Telling people whom to ask after a refused connection became possible in third-party (3P) deployments with Claude Desktop v6.28899.2, released 2026-11-19. The organization's server had to answer with HTTP 403 and a JSON-RPC error as the body, and the app could then display that error's message; a body in another form led to the usual error text. This applied to the error shown on clicking Connect on a managed connector's page.